**Matching prompt format to parser**

Reliable parsing of LLM output in the Claude Cookbook orchestrator-workers recipe rests on showing the model the precise XML layout expected. Both templates, the one for the planning orchestrator and the one for the workers, include "Return your response in this format:" followed by the tags. The Python code later looks for those identical names.

```python
extract_xml(orchestrator_response, "analysis")
extract_xml(orchestrator_response, "tasks")
extract_xml(worker_response, "response")
```

The three names shared between the prompts and `extract_xml` are `analysis` and `tasks` for the orchestrator and `response` for each worker.